**Briefing: what a Bedrock memory store reports about its origin and history**

In the Anthropic Terraform provider (`anthropics/anthropic`, public beta), `anthropic_beta_bedrock_memory_store` manages a named container for agent memories on Amazon Bedrock. Several of its read-only attributes record who made the store and when it changed.

**Creator.** `created_by` describes the caller that created the store. It is null when no creator was recorded. Four nested actor types are defined:

- `iam_user_actor` has `arn` and `iam_user_id`.
- `person_actor` has `issuer`, the person's identity provider, and `subject`, the person's subject at that provider.
- `role_actor` has `arn`, the IAM role's ARN, and `role_id`, the role's unique ID.
- `root_user_actor` has only `arn`, the root user's ARN.

One detail matters for IAM users. The `arn` under `iam_user_actor` is the user's ARN as it stood at the time of the request. A rename changes an IAM user's ARN but not the unique ID held in `iam_user_id`.

**The store's own ARN.** The ARNs under `created_by` belong to callers. The separate `resource_arn` attribute belongs to the memory store itself and is not an IAM role's ARN. Its value never changes, and it is null for a store that was created without one.

**Times.** `created_at` gives the creation time. `archived_at` gives the time of archiving and stays null for a store that hasn't been archived. `updated_at` gives the time of the last change. Archiving counts as such a change only once: it sets `updated_at` the first time and not afterward.